**Q: People type in bursts: one thought, then a correction, then an afterthought. If I forward each line to Claude Managed Agents (beta) as it arrives, do I get a jumble of replies?**

No. Messages sent to one session are queued, processed in order, and answered as a coherent turn, which suits chat bridges. Open the stream before sending. In this TypeScript sketch, `openStream` and `sendMessage` are your own wrappers for the SSE stream and for sending a `user.message`:

```ts
const stream = await openStream(sessionId);
await sendMessage(sessionId, "Summarize the README");
await sendMessage(sessionId, "Actually also check the CONTRIBUTING guide");
await sendMessage(sessionId, "And compare the two");
```

Read that stream for the combined response. A `user.message` gets a 400 at `budget_reached`, and at `requires_action` too, though async tools usually lift the latter.